**`status`, `taskType` and `taskId` in `WorkflowOutput`**

`WorkflowOutput` is the type that the `Workflow` tool returns in the TypeScript Agent SDK. Its `status` field says that the tool accepted the invocation and where the run goes: `"async_launched"` marks an in-process run, and `"remote_launched"` marks a run dispatched to a cloud session. The optional `taskType` gives the type of the registered background task and matches the status, as `"local_workflow"` or `"remote_agent"`. The `taskId` string is the background task identifier for the run.

```typescript
// Excerpt of WorkflowOutput
status: "async_launched" | "remote_launched";
taskId: string;
taskType?: "local_workflow" | "remote_agent";
```